**Q: I manage several client websites and I'm wary of an assistant removing something by accident. My understanding is that the iubenda plugin has Claude check with me first. Correct?**

That matches what the plugin's Claude marketplace listing says. For "iubenda: Privacy policy & cookie banner", it states: "Claude asks before anything final or permanent, like finalizing a policy or deleting a site."

The confirmation is described as applying to actions that are final or permanent, with finalizing a policy and deleting a site given as the two examples. Deletion is among the plugin's capabilities, since its tools include `delete_site`, `delete_privacy_cookie_policy`, `delete_terms_conditions`, `delete_cookie_solution` and `delete_site_pcp_service`.